**Extending a Claude message type with a subclass in Python**

A project that defined its own message class on top of the SDK's message type hits a `TypeError` under version 2 of the Anthropic Python SDK. The base it inherited from, one `TypedDict` in v1, is now a union, for `MessageParam` and `BetaMessageParam` alike. Constructor-style calls raise the same error and draw a type-checker warning, so messages are written as dicts, as in `message: MessageParam = {"role": "user", "content": "Hello"}`. For inheritance, the base should be the type for one role, such as `UserMessageParam`.